# Design note: isolation and attribution for background work in Claude Code

**Context.** A team lets Claude Code run background sessions and background subagents against its repositories. It has to settle where edits land, what happens at cleanup, and how to tell afterwards which agent ran a tool. A git worktree is a separate checkout of the same repository, and `EnterWorktree` is the step that the isolation setting below skips.

**Where edits land.** Claude Code 2.1.143 (May 15, 2026) introduced a setting aimed at repositories in which worktrees are impractical:

```
worktree.bgIsolation: "none"
```

With that value, background sessions change the working copy directly and do not go through `EnterWorktree`. The team applies it only to the one repository that cannot use worktrees.

**What cleanup does.** For the remaining repositories, the relevant change is also from 2.1.143. Worktree cleanup had a fallback to `rm -rf` for cases where `git worktree remove` failed, and the release took it away. The purpose was to stop gitignored files and work in progress from being lost. The team therefore treats 2.1.143 as its minimum version.

**Who did what.** Attribution comes from OpenTelemetry (OTEL) traces. Version 2.1.145 (May 19, 2026) attached `agent_id` and `parent_agent_id` to spans named `claude_code.tool`. It also fixed trace parenting, placing a background subagent's spans under the span of the Agent tool call that dispatched the subagent. Dashboards that group tool calls by agent need 2.1.145 or later for these attributes, so machines that feed those dashboards get the higher minimum.